# Help desk ticket: "The admin we removed can still call the Claude API"

**Reported by Farah:** Our offboarding script called the Claude Admin API on Monday to remove Callum, an admin in our Claude Console organization. His personal key still works, and so does his key in the Claude Code workspace. The log shows a 400 error. I reran the script with a different credential and got 400 again.

**Reply from the platform team:**

The working keys and the error point to the same cause: Callum is still a member. A removal request that fails leaves access in place.

Both keys you tested depend on membership. A personal key stops working once its user is removed from the organization. A key in the Claude Code workspace is bound to the member who created it and stops at the same event. Since both still respond, the removal never took effect.

On the 400 error, first confirm that one of your attempts used the right credential for managing admins, since Console organizations allow admin removal through the API only then. If it did, more credential swapping may not help. In a few organizations, this request returns 400 with any credential, and ours could be one of them.

There is one more thing to plan for after Callum is removed. His removal won't disable every key connected to him:

- **Will stop:** his personal keys and his Claude Code workspace keys.
- **Will keep working:** service account keys he created (keys that act as a non-human identity) and ordinary workspace API keys.

Please list the keys in the second group so their owning teams can decide what to do with each one.